An engineering lead at a small software firm is planning an assistant that works with Zoom data. Her team disagrees: some want to call Zoom's regular endpoints directly, some want the AI to reach Zoom through tool servers, and one person suggests mixing the two.

The guide that settles this kind of question is "APIs vs MCP Routing", listed in the use-case index of the `zoom-general` skill in the partner-built Zoom plugin for Claude (repository anthropics/knowledge-work-plugins). It lives at `use-cases/apis-vs-mcp-routing.md`. Its purpose is to choose among three designs, API-only, MCP-only, or hybrid routing, using official Zoom criteria. The skill's use-case table frames the same choice as deterministic Zoom APIs versus AI-driven MCP versus a hybrid design, and names the `zoom-rest-api` and `zoom-mcp` skills, alone or together, as the ones needed.